The marketplace listing for Legal, a Claude plugin for in-house legal teams, shows six skills under the heading "What's included". In the order shown, they are `brief`, `compliance-check`, `legal-response`, `legal-risk-assessment`, `meeting-briefing` and `review-contract`. Each appears with a short description of what the skill does and when to use it.